Reusing the namespace of a removed Claude Enterprise MCP tunnel install is safe only when none of that install's Secrets predate your connect token step, because setup keeps a certificate authority (CA) found there. `kubectl` signals the reuse with an `AlreadyExists` error. Should a leftover turn up, redo the connect token step with a different install name, and remove any `tunnel-connect` Secret that you just made in the old namespace. The command that reveals leftovers is this one:

```bash
kubectl -n mcp-tunnel get secrets
```